**`"type": "stdio"` entries in `mcp_servers`**

In the Claude Agent SDK for Python, an entry with `"type": "stdio"` in the `mcp_servers` option of `ClaudeAgentOptions` describes an external MCP server, meaning one that runs as a separate process. The entry is a dict stored under the server's name. It holds a `"command"` and may also hold an `"args"` list.

```python
from claude_agent_sdk import ClaudeAgentOptions

options = ClaudeAgentOptions(
    mcp_servers={
        "calculator": {
            "type": "stdio",
            "command": "python",
            "args": ["-m", "calculator_server"]
        }
    }
)
```

Here the name is `calculator`, the command is `python`, and the arguments are `-m` and `calculator_server`.